Picture a long research PDF of which the user wants a single section. Putting the entire file in context spends tokens on material that goes unused. Claude 4.6 and later models, along with Claude Mythos Preview, can instead run code over the fetched content and load only what is relevant, an approach that also fits structured webpage data and other large documents. In the Claude API this is web fetch dynamic filtering, enabled by `web_fetch_20260209` or any later version (unavailable on Microsoft Foundry deployments hosted on Azure).